**How many threads can one workflow run have going in parallel, and where do I raise that?**

*Asked about dynamic workflows in Claude Managed Agents (beta).*

You can't raise it. A workflow run is work the agent starts to handle many pieces, such as hundreds of documents, across separate threads, and its limits are set by the server and are not configurable. Today, at most 64 threads work at once in a single run. Once 64 are busy, the run creates no more threads until one of them finishes. Treat 64 as a description of current behavior: the API doesn't promise that number, so avoid writing client logic that depends on exactly 64 concurrent threads.